In 96 of the 96 traces that involved shipping, or 48% of all traces, the shipping subagent followed the orders subagent. That finding comes from the 2026-10-09 audit of the support-desk example in anthropics/single-agent-loop-kit. Shipping had no way to begin until orders returned a result, it used roughly 760 input tokens a call, and orders contributed nothing to the chain except a tracking id. The as-tool run's `PLAN.md` therefore combined the two, recording `merge:shipping` for orders and `merge:orders` for shipping.